**Q: Threshold compaction, Messages API, Claude Haiku 5.5: default, minimum, and what gets counted?**

Compaction at a token threshold summarizes a conversation once the prompt reaches a trigger size. The default trigger is 150,000 tokens, and 50,000 is the lowest value allowed.

As for counting, Anthropic's October 21, 2026 test on Claude Haiku 5.5 found that compaction ran at the first request whose entire prompt had reached the trigger. That total included the system prompt, tokens read from the prompt cache, and tokens written to it. Three extra sessions with a 22,000-token system prompt and a 50,000 trigger confirmed that the system prompt counts, so subtract it when you estimate how much conversation fits before compaction runs.